# Reference entry: new error and stop signals, Anthropic TypeScript SDK 1.21.0 to 1.24.0

An application that branches on error codes or stop reasons from the Claude API has more values to recognize after these releases of the Anthropic TypeScript SDK.

**Error codes, by release**

- 1.21.0 (2026-12-14): `mcp_server_name_invalid`
- 1.23.0 (2026-12-18): `organization_mcp_servers_disabled`, `organization_media_urls_disabled` and `schema_compilation_rate_limit_exceeded`
- 1.24.0 (2026-12-21): `cmek_not_approved`, on message creation

**Stop reason**

A stop reason states why a response ended. Version 1.24.0 added `schema_enforcement_failed` as one. It shipped together with the model names `claude-opus-5-6` and `claude-sonnet-5-6` and with thinking titles, which were in beta.

**Relocated error types**

When plugins left beta in 1.21.0, the error and details types for `plugin_name_taken`, `registration_pending`, `scan_failed`, `scan_pending`, `skill_name_taken` and `unsupported_charset` moved out of the beta namespace and lost the Beta prefix in their names. Handlers that refer to the old names need updating. Among the plugin types, the target of an installation setting also lost its `organization_member` variant in that release.

**Tracing refusals**

Version 1.21.0 added the refusal category to the client's OpenTelemetry spans, the trace records that the SDK client produces. The release also relaxed a type on the request side, accepting a plain map for a custom tool's input schema.